The Claude for Legal dashboard template, in Anthropic's claude-for-legal repository, fixes six parts in top-to-bottom order:

1. Title and metadata, on one line: what the dashboard is, when it was generated and what it covers.
2. Summary stats.
3. The reviewer note.
4. Chart(s).
5. The table.
6. The decision tree, asking "What next?" with the same options as the text output.

Clever layouts are forbidden. Every dashboard looks the same so that the reader knows where to look.